**Since Entra ID tokens identify users, `supplier: azure` should give our gateway per-person usage reports from self-hosted Claude Managed Agents, right?**

It won't. The token from the `azure` credential supplier names the server's own Azure identity and no person. A model gateway that must know which person is calling needs the `oauth_exchange` supplier instead. There, the server calls a callback that you build, passes the session's creator as `principal`, and exchanges the returned assertion for an access token that can name one user.

If identifying the server is enough, `azure` fits a gateway that checks Microsoft Entra ID tokens against its own app registration. Before you rely on it, run a turn through the gateway under the identity that your servers will use.